**My plugin's hook shows "hook failed" in the Claude Code transcript. Where do I see why?**

Read the stderr, the error output from the hook's command. Claude Code prints it in the transcript in one of two places: under a `<hook name> hook failed` notice, or after the text `hook error: Failed with non-blocking status code:`.

A few errors have their own known fixes, including `/bin/sh: node: command not found`, a plugin path cut off at a space, and `Failed to run: Plugin directory does not exist: <path>`. For any error outside those, turn on debug logging and use it to capture the full stderr, then work from the complete output.